**Having added a Haiku researcher, I'm tempted to delete `{"type": "self"}` from my lead's roster. Does it still have a purpose?**

It has a narrow one. In the two-tier research pattern for Claude Managed Agents (beta), a lead on Claude Opus 5.6 sends bulk reading to a worker on Claude Haiku 5.5. The `{"type": "self"}` entry lets the lead spawn a copy of itself with the same model, system prompt and tools, minus the ability to delegate further. That copy is reserved for a sub-analysis that needs the lead's full capability.

Planning, verification and the final synthesis do not go to the cheaper worker. The example lead's `system` prompt states the rule this way: "Keep verification and the final synthesis for yourself; spawn a copy of yourself only for a sub-analysis that needs your full capability."